Recorded workflows in Claude in Chrome, where you perform steps yourself so that Claude learns to repeat them, are available in the classic side panel only. The classic panel is the previous version of the side panel, and you can return to it at any time. Open the side panel in Chrome, click the three dots in the upper right corner, and select "Switch back to classic."